A genealogy research assistant deletes its ten oldest messages whenever a chat gets long, and users complain that it forgets which ancestor they started with. The developer would accept a summary in place of the old turns and needs nothing preserved verbatim.

Threshold compaction, in beta on the Messages API, handles this inside an ordinary request: when input tokens reach the trigger, the API summarizes the conversation and returns a `compaction` block. In the Python SDK with Claude Opus 5.6:

```python
response = client.beta.messages.create(
    betas=["compact-2026-01-12"],
    model="claude-opus-5-6",
    max_tokens=16000,
    messages=messages,
    context_management={
        "edits": [
            {
                "type": "compact_20260112",
                "trigger": {"type": "input_tokens", "value": 100000},
            }
        ]
    },
)
messages.append({"role": "assistant", "content": response.content})
```

The last line appends all of `response.content`, not just the text, so any `compaction` block travels into later requests automatically. The edit must stay on every request that contains such a block; without it, the request returns a 400 error.